Flaky parsing plagues a job-board scraper that turns postings into records, and the developer wants Claude's replies held to a schema. His organization has legacy zero data retention (Legacy ZDR). The feature's ZDR rating has a word in parentheses, so he has shelved the idea and kept his regex repairs.

He can go ahead. Claude API features rated "Yes (qualified)" are allowed under a Legacy ZDR arrangement. They do not retain prompts or Claude's outputs; they keep only a minimal, documented set of technical data.

Structured outputs on `/v1/messages` is one such feature: only the JSON schema is cached, for up to 24 hours since last use, and the same holds for strict tool use (`strict: true`). Cache diagnostics (`diagnostics`) is another. It briefly retains a fingerprint of cryptographic hashes and token-count estimates for comparison with the next request.